**Design Note: Piloting MCP Tunnels on One Host**

*Status.* MCP tunnels on Claude Platform are a research preview, so the team must request access through claude.com/form/mcp-tunnels. Claude Enterprise is covered by its own MCP tunnels documentation and is outside this plan.

*Topology.* We will run the tunnel stack as hardened containers on one host with Docker Compose, and can copy the configuration to more hosts later for availability. The compose file is a reference design; adjusting it to our security requirements is our job.

*Authentication on the pilot VM.* We will use programmatic access, which is recommended and requires an OIDC identity provider on the host, such as SPIFFE or the cloud VM's metadata server. The compose file holds `setup`, `cloudflared` and `mcp-proxy`. The `setup` service reuses the `us-docker.pkg.dev/anthropic-public-registry/images/mcp-proxy` image with entrypoint `/setup` and `profiles: ["setup"]`, executing `init --api-url=https://api.anthropic.com --output=dir:/data --token-version=1`. Launched with `docker compose run --rm setup`, it uses Workload Identity Federation to obtain the tunnel token, create a certificate authority (CA) and server certificate, and register the CA with Anthropic.

*Hosts without an identity provider.* These follow the manual flow, which has no `setup` service. Someone retrieves the token from the Claude Console, generates the CA and server certificate, and registers the CA there. Such hosts need `openssl` 1.1.1 or newer alongside Docker and Docker Compose.

*Test upstream.* A minimal Python server built on `MCPServer("hello-server")` from `mcp.server`, with one `@mcp.tool()` function, will start via `mcp.run(transport="streamable-http", host="0.0.0.0", port=9000, stateless_http=True)`. Saved as `hello_server.py`, it runs in a `hello-mcp` service on `python:3.13-slim` with `sh -c "pip install --quiet mcp && python hello_server.py"`.